**Is it my key, or is it my code?**

Before generating any documents, Rashid, an IT administrator at a school district, wants proof that his setup can reach the Anthropic API. He would rather not debug a complicated file request first.

The Claude Cookbook notebook on Claude Skills (October 14, 2025) tests the connection with a small, non-beta call in the anthropic Python SDK:

```python
import os
from anthropic import Anthropic

client = Anthropic(api_key=os.getenv("ANTHROPIC_API_KEY"))
MODEL = os.getenv("ANTHROPIC_MODEL", "claude-sonnet-4-6")

response = client.messages.create(
    model=MODEL,
    max_tokens=100,
    messages=[{"role": "user",
               "content": "Say 'Connection successful!' if you can read this."}],
)
print(response.content[0].text)
print(response.usage.input_tokens, response.usage.output_tokens)
```

The reply text comes from `response.content[0].text`, and token usage comes from `response.usage.input_tokens` and `response.usage.output_tokens`. This call checks connectivity only; requests that use Skills go through `client.beta.messages.create()`.